**Briefing: access and writes in the Fulfil connector for Claude**

*What it is.* A connector for Fulfil appears in the Claude marketplace on claude.com. Fulfil is an ERP (enterprise resource planning system) aimed at growing e-commerce brands, and the connector lets people use Claude both to ask questions and to get work done across orders, inventory, fulfillment, EDI (electronic data interchange) and accounting.

*Where it connects.* Each merchant connects to their own Fulfil subdomain.

*Whose access applies.* Access is scoped to the person asking. Every request runs as the signed-in user over OAuth, an authorization protocol. That user's permissions, model access and record rules all apply to the request. Fulfil's listing states the result this way: "Claude can't see or change anything that user couldn't already see or change in Fulfil."

*What Claude can change.* The connector is not limited to lookups. Claude can confirm a sale, create or update a record, or move a document through its workflow.

*What governs a change.* Writes made through the connector follow the same permissions and workflow rules as the Fulfil app. A request to confirm a sale, for example, is carried out as the user who made it and is held to the rules that the app would apply to that user.